**Q: I'm new to managing Claude Desktop. What is a "device key," and where does it live?**

A device key is a setting that your device management tool installs on a computer, and an IT administrator is the one who sets it. On macOS it goes in a configuration profile. On Windows it goes in the registry under `HKEY_LOCAL_MACHINE`. Because it belongs to the computer, it applies no matter which account signs in to Claude Desktop, personal accounts included. For desktop extensions, a key that turns off extensions or the extension directory takes priority over your Team or Enterprise organization settings. For example, `isDesktopExtensionDirectoryEnabled` set to `false` stops directory installs on that computer even for extensions your organization uploaded.